# Keeping a very long Claude conversation whole in a trace

About 4 MB is what a full 1M-token context window takes up in an OpenTelemetry span. By default, a Full content span from the Claude API or Anthropic SDK (one that includes prompts and responses) holds just 0.75 MB, which suits English text up to a 200k-token context window. Anything over that gets shortened. Provided that your observability platform takes bigger payloads, the fix is to raise or remove the setting responsible, the content limit.